**Zoom granular scopes for basic meeting create/read/update/delete?**

The granular OAuth scopes reference in the Zoom plugin for Claude (a partner-built plugin in Anthropic's knowledge-work-plugins repository) lists these for core meeting operations:

| Operation | Scope |
|---|---|
| Create a meeting | `meeting:write:meeting` |
| Get a meeting | `meeting:read:meeting` |
| Update a meeting | `meeting:update:meeting` |
| Delete a meeting | `meeting:delete:meeting` |
| List meetings | `meeting:read:list_meetings` |
| Update meeting status | `meeting:update:status` |

All six also appear with `:admin` and `:master` suffixes, as in `meeting:delete:meeting:admin` and `meeting:delete:meeting:master`. Listing meetings has its own scope, separate from the one for getting a single meeting, and changing a meeting's status is likewise separate from updating the meeting.